An agent proxy rule, which decides what happens to a session's matching outbound requests, can match only certain HTTP methods or all of them. The Claude Compliance API reports which case applies in the `methods` field of the `ccr_agent_proxy_rule_created` and `ccr_agent_proxy_rule_updated` activities, both returned by `GET /v1/compliance/activities`. A rule limited to `GET` requests shows this value:

```json
"methods": ["GET"]
```

When the array is empty, no method restriction is in place and requests of every HTTP method match.